**My action archives a bunch of emails. What's the pattern for that, and how do I get the inbox to update afterwards?**

Follow the `archive_old_newsletters` handler in the email-agent demo (claude-agent-sdk-demos repository, v2 Actions specification). The handler, the async TypeScript function behind a one-click action, loops over the emails its search found and archives them one at a time by `message_id`. Its success result sets `refreshInbox: true`, the flag that asks for an inbox refresh after the action:

```typescript
let archived = 0;
for (const email of emails) {
  await context.archiveEmail(email.message_id);
  archived++;
}
```

```typescript
return {
  success: true,
  message: `Archived ${archived} newsletters older than ${daysOld} days`,
  data: {
    archivedCount: archived,
    daysOld,
    sources: ["TechCrunch", "Morning Brew", "Hacker News"]
  },
  refreshInbox: true
};
```

The `data` object reports the count, the age threshold in days, and the newsletter names.